**Q: I inherited Claude admin duties from a coworker who left. What should I figure out before touching anything?**

Work out which kind of organization you were handed, because that decides which admin material applies to you. There are two kinds:

- A **Claude Console organization** is for building with the Claude API. You manage it in the Claude Console at https://platform.claude.com/settings/organization.
- A **Claude Enterprise organization** is for using Claude apps such as claude.ai. You manage it from Organization settings at https://claude.ai/admin-settings.

A quick test is to ask what your team does with Claude. Engineers whose code sends requests to the API point to the Console type. Staff who work inside the claude.ai app point to the Enterprise type.